**Q: Our chat product mostly gets quick questions, yet Claude deliberates more often than I'd like. Any wording that tells it when reasoning is worth it?**

Yes. With adaptive thinking, where Claude decides how much to reason, a large or complex system prompt can lead it to think more often than you want. You can spell out when thinking is warranted:

```text
Thinking adds latency and should only be used when it will meaningfully improve
answer quality - typically for problems that require multistep reasoning. When in
doubt, respond directly.
```

Depending on the model, the `effort` setting can be the better control. On Claude Fable 5.2, lower the effort level instead of adding this prompt. On Claude Sonnet 5.6, try `low` effort first.